An agent's first attempt may miss some of the developer's success criteria. In Claude Managed Agents, a session with a rubric (the written list of those criteria) continues past that attempt: Claude gets feedback, corrects the gaps and submits again, repeating until the output satisfies the rubric. The feedback comes from an evaluator working separately in a context window of its own, known as the grader.